Marcus clicks a link from his team's handbook that is supposed to start Claude Code in the payments project. A terminal opens, but the session is in his home folder. His teammates get the right project from the same link.

The link is a Claude Code deep link that uses the `repo` parameter:

```text
claude-cli://open?repo=acme/payments
```

`repo` takes a GitHub `owner/name` slug. Claude Code resolves that slug to a local clone it has seen before and starts there. When the user has no matching clone, the session opens in the home directory instead, which is what Marcus saw. Claude Code records a directory when `claude` runs in a Git repository, so he runs `claude` inside his clone of `acme/payments` and clicks the link again.